**Seat shortages in Claude Enterprise domain claiming**

Domain claiming moves personal Claude accounts on a verified domain into a Claude Enterprise workspace, and the organization may not have enough seats available for the migrated users. The way the shortage shows up depends on how the plan was bought. With an Enterprise plan purchased directly through Anthropic, the admin sees an error message in organization settings with a prompt to buy more seats. With one purchased through the AWS Marketplace, migrated users who try to log in after the migration see a message asking them to contact their admin.